Name and description lengths are capped in Claude Managed Agents (beta) dynamic workflows, the feature that lets an agent start a workflow run for work with many pieces. The name of a run is cut to 64 characters, and so is the name of each phase in the run. Descriptions are cut to 256 characters. Both lengths belong to the limits that the server sets and that your code can't configure.